**Every search my Claude Managed Agents agent runs comes back with nothing, and no page ever loads. Here's my config. What did I miss?**

```json
{
  "networking": {
    "type": "limited",
    "allow_package_managers": true,
    "allow_mcp_servers": true
  }
}
```

You have no hosts in `allowed_hosts`. In a Claude Managed Agents (beta) environment with `limited` networking, that list applies to `web_fetch` and `web_search`, and when it lists no hosts, neither tool returns a page or a search result. Your two flags don't help: they permit package registries and the agent's MCP server endpoints, but they add no hosts for the web tools.

List the sites you need in `allowed_hosts` and also in the tool's `allowed_domains`, on its `configs` entry in the agent toolset. Those hosts then become open to the sandbox as well.